Create Tunnel Certificate is a beta endpoint of the Claude Admin API, called as `POST /v1/organizations/tunnels/{tunnel_id}/certificates`. It registers a public CA (certificate authority) certificate for the MCP tunnel named in the path. The endpoint is deprecated and will be removed after a migration window. Its replacement is `/v1/tunnels` on the Claude API, which is where new integrations should go.